**Q: When Claude Tag spots a gap in a dashboard at Anthropic, does a person look at the fix before it goes in? I'd guess so, but I'm curious how it plays out.**

In the case Anthropic's data team described on August 13, 2026, yes. An Anthropic team member asked in a public Slack channel whether a dashboard included a new usage category. Within 90 seconds, Claude Tag explained how the data was defined, confirmed that the new segment was missing, proposed a fix, and drafted a PR (pull request). A data scientist then reviewed and approved it. After that approval, Claude merged the PR and refreshed the dashboard.